Five tools come with the Claude marketplace plugin for managing the Lightfield customer relationship management (CRM) system from a conversation. Two have names that refer to reading and writing: `read_from_lightfield` and `write_to_lightfield`. Another two have names that refer to the API: `get_lightfield_api_details` and `search_lightfield_api_docs`. The fifth is `get_current_user`. Together they make up the tool list shown for the Lightfield plugin.